An infrastructure engineer, Farid, points Claude Code at a custom `ANTHROPIC_BASE_URL`. At some point it warned that it doesn't recognize his model ID, and he ignored the warning. Now long sessions end with an error starting `Prompt is too long · automatic compaction failed`, even though his model accepts more than that.

The warning he skipped can name the context window Claude Code assumed. When the model's real window differs, he should give Claude Code the real one.

For his combination of a custom `ANTHROPIC_BASE_URL` and that error, there are two fixes: set the model's context window, or update to v2.1.299 or later. Before v2.1.299, Claude Code ended the turn with that message near the assumed 200K window instead of sending the request.